To place a prompt-caching breakpoint at a particular tool definition in a Claude API request, add `cache_control` to that entry in the `tools` array. Every kind of tool accepts it, though a tool with `defer_loading: true` can't carry it. Placement needs care with the computer use and browser use toolsets (`computer_toolset_20260801` and `browser_toolset_20260801`), where a single entry stands for several member tools. Their `configs` object adjusts individual members and is the wrong location for a breakpoint; the toolset entry itself holds it:

```json
{
  "type": "computer_toolset_20260801",
  "cache_control": { "type": "ephemeral" }
}
```